`setup.skip` is a chart value that stops the setup component of the Claude Enterprise MCP tunnel stack from running on Argo CD full syncs. With your own certificate authority (CA), set `setup.skip: true` after the first sync, then sync again. The component can't check your CA or domain against the tunnel. As a result, a run after a change to the CA's Secret or to `tunnel.domain` can give running pods a certificate that the tunnel doesn't trust.

```yaml
setup:
  skip: true
```